**The `github_repository` mount in Claude Managed Agents**

A `github_repository` mount places a repository's files inside the session's sandbox in Claude Managed Agents, Anthropic's hosted agent service. The mount is filesystem-only: the agent can change files there, but the mount gives it no way to open a pull request. PR creation requires the GitHub MCP server as well. The working sequence has three steps: edit the files in the mount, push the branch using the `bash` tool, and then call the GitHub MCP server's `create_pull_request` tool.